**Approving or refusing a tool call ahead of the user**

Sometimes a Claude Code mod needs to settle whether a tool call may run without waiting for the user to be asked. Claude Code makes that decision at one named event, and a mod can attach a hook (a function Claude Code runs when the event happens) to approve or refuse the call there. The event to handle for this purpose is `tool.check`.